A developer at a freight brokerage runs a Claude Managed Agents session for each shipment quote and is writing the type definition for the notifications that Anthropic POSTs to her HTTPS endpoint. She needs to know what the request body looks like before the first delivery arrives.

These notifications are Managed Agents webhooks, and their JSON body is an envelope with four top-level fields: `type`, `id`, `created_at` and `data`. The `type` field holds the value `"event"`, and `data` is a nested object that names the kind of event and the resource IDs involved.

```json
{
  "type": "event",
  "id": "whe_9d5c1f7e...",
  "created_at": "2026-03-18T14:05:22Z",
  "data": {
    "type": "session.status_idled",
    "id": "session_01XYZ...",
    "session_id": "session_01XYZ...",
    "organization_id": "8a3d2f1e-...",
    "workspace_id": "c7b0e4d9-..."
  }
}
```

The payload is thin, so her type needs no field for session contents. The handler fetches the resource to read its current state.